**Where does the "expected algorithm" come from in a custom verifier?**

*My own code verifies Sign in with Claude ID tokens, and it needs a value to compare the header's `alg` against. What's the reference?*

Use the **ID token signing algorithm** shown on your app's **Settings** tab in the Claude Console. The token's `alg`, which names the algorithm that signed it, must equal that value, and your code rejects any other. With ES256 on the tab, an RS256 token is refused, and the reverse holds as well. The one exception is an algorithm switch, which takes effect within 2 minutes. During the switch, accept both ES256 and RS256. Sign in with Claude is currently in beta.